A conversation held in the classic side panel of the Claude in Chrome extension may never be recorded for the Compliance API, whose session endpoints serve Claude Enterprise only. The same goes for one started by a scheduled shortcut, since both are local sessions. Capture does not take place under either of two conditions: the organization has HIPAA readiness enabled, or zero data retention (ZDR) is in effect for those sessions.